The `actor` object on a Claude Academy enrollment says which member the course record belongs to. When its type is `user_actor`, it has `user_id` and `email_address`. Anthropic can add further actor types, so Python code that reads the Admin API's list tests the type before touching those fields. The endpoint serves Claude Enterprise organizations without HIPAA readiness enabled and needs a `read:academy` key.

```python
client = anthropic.Anthropic()

for enrollment in client.organization.academy.enrollments.list(
    order_by="updated_at", order="asc", limit=1000
):
    if enrollment.actor.type == "user_actor":
        print(enrollment.actor.user_id, enrollment.actor.email_address)
```